**Q: I've designed trials for years. My understanding is that Anthropic's clinical-trial-protocol skill assumes superiority unless told otherwise. Correct?**

Correct: superiority is the default in the prompts that Step 4 of the skill shows the user. Before sizing a trial, Step 4 determines the design on two axes, reading from protocol Section 4 (Study Design). One axis is randomized controlled trial (RCT) versus single-arm. The other is superiority, meaning showing the intervention is better than control, versus non-inferiority, meaning showing it is not worse than control. The user is also asked to choose between those two. For non-inferiority designs, whether named in Section 4 or by the user, the skill says not to run its calculator script, because the script takes no non-inferiority margin.